Marisol runs two Claude Code sessions on her laptop. One is refactoring a shared date library, and the other is building an invoice screen on top of it. A third session of hers runs in the cloud. Each time the refactor renames a function, she learns about it only when the invoice work breaks.

Cross-session messaging in Claude Code addresses this. It lets Claude list and message her other Claude Code sessions, whether they are on the same machine, on another machine or in the cloud. The refactoring session's Claude can warn the invoice session about a breaking change before Marisol notices it. Likewise, once one session settles a question that has another session blocked, Claude can send the answer over. The feature needs Claude Code v2.1.224 or later on macOS and Linux, or v2.1.234 or later on native Windows.